Someone who wants to call the Claude API from a shell prompt or a shell script has an official tool for the job. The tool handles sending messages, working with agents and their sessions, uploading files, and scripting against any endpoint the API offers. That tool is the Claude Platform's CLI, and its command name is `ant`. A first request with it is typically a message sent through `ant messages create`.